Devon writes the setup script for new hires' laptops. One Claude Code plugin includes a packaged MCP server (an MCPB bundle) that won't start until a required setting is filled in, and he has been emailing everyone manual steps.

The settings come from the `user_config` block in the bundle's manifest, and Claude Code offers two ways to supply them. Interactively, for a plugin from a marketplace, the user opens `/plugin`, selects the plugin on the **Installed** tab and chooses **Configure**. From the shell, the value can be given at install by passing this option to `claude plugin install`:

```
--config <server>.<key>=<value>
```

The second route suits Devon's script, under two conditions. The machines need Claude Code v2.1.285 or later, and the bundle must be packaged inside the plugin.